Nobody at a three-person parking-reservation startup has time to look after the homemade charting server that tracks both their web backend and their Messages API calls. They want the AI step and the ordinary code shown together.

With OpenTelemetry tracing, each Claude request can appear inside the application's own traces, the end-to-end records of a request through the system. Two partners to consider as the receiving platform are Grafana Cloud, a fully managed open observability platform, and Pydantic Logfire, which offers production-grade AI and general observability.

The team can install the Anthropic SDK and register a tracer provider without any special permission. An Admin can also add a destination in the Claude Console or Admin API. Selecting a partner platform as the **Provider** makes the Console set a content limit that the platform accepts.